Because her invoices come through Azure, the founder of a pet-name and adoption-bio generator assumes that Microsoft's paperwork is the only thing she has to read about how the text she sends to Claude is treated.

Anthropic's terms apply as well. A customer who uses Claude through Microsoft Foundry is subject to Anthropic's data use terms, published at https://www.anthropic.com/legal. In this arrangement Anthropic acts as an independent processor for Microsoft, and Anthropic provides its safety and data commitments.

She adds that page to her reading list before launch. One further rule is about timing, and it applies to any customer who has data retention or HIPAA requirements: review the data handling rules for Claude in Microsoft Foundry before sending data, not after the first requests have gone out.